**Three platforms with server-checked custom tool calls**

Developers using Claude Managed Agents through Claude Models on Google Cloud (Anthropic managed), Claude Platform on AWS or the Claude API can have the server allow, deny or ask about each call to their custom tools. On these three platforms the capability had beta status when Anthropic announced it on December 9, 2026. The feature is named auto mode for custom tools.